A student working on a Linux machine finds her Claude Code display scrambled, with half the screen blank. She is about to quit and start over, which she also does whenever she needs her ordinary shell for a minute.

Neither case calls for quitting. `Ctrl+L` forces a full redraw of the terminal while keeping both her input and the conversation history, and it is the way to recover a garbled or partially blank display.

For a trip to the shell, `Ctrl+Z` suspends the Claude Code process and returns her to it. This shortcut is Unix only. When she is finished, she resumes with:

```
fg
```